A real estate brokerage's monitor has produced two names: an agent almost out of Claude Enterprise budget, and an analyst whose spending leapt this week. So far it only logs them.

One Spend Limits API call, `POST /v1/organizations/spend_limits`, handles both. It can raise the agent's cap or adjust the analyst's by writing a per-user override. In the Python SDK:

```python
import anthropic

client = anthropic.Anthropic()

spend_limit = client.beta.organization.spend_limits.set(
    scope={"type": "user", "user_id": "user_01AbCdEfGh"}, amount="75000"
)
```

The `amount` is in minor units such as cents, and an existing limit for that user and period is overwritten in place. The call requires a Claude Enterprise organization and an Enterprise Admin API key with `write:spend_limits`.

Contacting the member is an alternative in both cases. For the agent, approving a pending increase request also works if one exists.